The pre-market briefing use case in Anthropic's guide "The AI Investment Firm" has Claude draft a one-page brief before market open, ready by the time the desk arrives. The brief covers overnight breaks (reconciliation mismatches), fails (trades that did not settle), margin calls, escalations, and the follow-up for each break. It is one of the guide's four main middle-office operations use cases.